A bug in the container that ends TLS and parses an agent's traffic could hand that agent the gateway client certificate, which can approve rules and create sandboxes. The architecture document of the openshell-policy reference for Claude Managed Agents states this risk for the sandbox supervisor. Its proposed fix is a separate supervisor certificate whose subject the gateway maps to no user, though the choice of subject remains open pending NVIDIA's word. The cause is that only one client certificate comes out of `make pki`, and `gateway.toml` reuses it as the Docker driver's `guest_tls_cert` when the setup is `stack/openshell`.